**Q: We restrict the built-in browser and saved SSH passwords for our Claude Desktop users. If the app starts and can't reach our organization's settings, do those restrictions lapse?**

Since Claude Desktop v6.6395.0 (2026-11-17), they hold. That release changed Code so that admin restrictions on the built-in browser and on saved SSH passwords are remembered from an earlier launch. The remembered restrictions stay in force while your organization's settings are still loading, and also when those settings can't be reached.

One exception matters for some administrators: this change doesn't apply to third-party deployments of Claude Desktop.